**Glossary: five terms met when arranging zero data retention on the Claude API**

**Covered Model.** A model that requires 30-day data retention unless the organization qualifies to use it with zero data retention. Claude Opus 5.6 is one.

**Platform Zero Data Retention terms.** Terms that a platform offering Claude to its own customers must accept to use Claude Opus 5.6 under legacy zero data retention (Legacy ZDR). Two exceptions exist: terms the platform signed earlier already cover the model, or the account team confirms that the platform has only non-promptable offerings. Neither exception removes the need for the account team to confirm eligibility.

**Verification Portal.** The place where an organization with no Anthropic account team applies to use Claude Opus 5.6 under Legacy ZDR, unless it already qualifies for Enterprise Frontier Safeguards. Some applicants are not approved. For one that must apply, coverage of the model under its existing arrangement begins only at approval.

**Default workspace.** The workspace that receives requests from people who sign in to certain apps with a Claude Console account and pick no workspace. Turning on 30-day retention here also retains those fallback requests, so an organization that wants to avoid that enables retention in another workspace. The same move applies when the Console reports that the default workspace's retention is managed at the organization level.

**Sealed Safety Data.** Under Enterprise Frontier Safeguards zero data retention (EFS ZDR, in beta), data that goes to the customer's own storage. It explains why "not stored" in an EFS ZDR rating means not stored by Anthropic. Those ratings hold for `api.anthropic.com` only, and only after the EFS setup takes effect.